**`CLAUDE_CODE_REMOTE_SESSION_ID`**

`CLAUDE_CODE_REMOTE_SESSION_ID` is the environment variable from which a Claude Code cloud session reads its own ID. Every cloud session has a transcript URL on claude.ai, and the ID lets the session produce a traceable link to it. That link can go in PR bodies, commit messages, Slack posts, or generated reports, so a reviewer can open the run that produced them. The value's `cse_` prefix must become `session_` in the URL.